Prompt caching gets two lessons in Claude Academy's "Claude with Amazon Bedrock" course, one on prompt caching itself and one on its rules. They follow four other lessons, which deal with extended thinking, image support, PDF support and citations. A learner searching the course outline for any of these topics should look under the module titled "Features of Claude".